A paralegal preparing a production wants to know what will happen, step by step, if he hands a list of withheld documents to Claude. In the litigation-legal plugin from Anthropic's claude-for-legal repository, the /privilege-log-review skill sets the sequence.

First, it tells Claude to load the review protocol and the privilege log format from the practice configuration file:

```
~/.claude/plugins/config/claude-for-legal/litigation-legal/CLAUDE.md
```

Claude then follows the skill's workflow and places each entry in one of three groups: obviously privileged, obviously not privileged, or needing attorney review. Flags come with reasons. The output is a reviewed log with those flags attached.

The paralegal cannot send that output straight to production. An attorney reviews every flag before production, and the skill's wording on this is firm: "This is first pass. Attorney reviews every flag. No exceptions."